Files, skills, batches and Managed Agents resources belong to the Anthropic organization in which they exist, and they stay there when a company sets up Claude Models on Google Cloud (Anthropic managed). Setup creates a new organization, separate from the old one, so those four kinds of resource are left behind. Restricted betas follow a related rule: a beta open only to selected organizations is usable on this platform only if the new organization has the same access.